Ray handles technology for a law school's clinical program, which tracks its matters in Clio, a case management system. The clinic director asks him whether calls and emails already stored there will show up in the new client contact record without anyone typing them in.

They will not in v1. The `/client-comms-log` skill, part of the legal-clinic plugin in Anthropic's claude-for-legal GitHub repository, does not log communications automatically from outside systems. Its documentation says that if a clinic uses a case management system such as Clio, an integration could pull call logs and emails automatically, and then states: "That's a future add; not v1."

Ray tells the director that entries come from students. After each contact, a student runs the default mode, supplies the details, and confirms the formatted entry before it is appended:

```
/client-comms-log [case-id] --add
```